Samuel, setting up Claude for Government for a regional transit authority, wants to jump ahead and decide where employees go when they sign in. He hasn't yet checked whether there is anywhere to send them.

Routing in Claude for Government places people into organizations, so a tenant must have at least one organization before any routing can happen. The Organizations step of the tenant setup wizard, which comes before the Routing step, covers this.

What Samuel does depends on what he sees there. When Anthropic has already created an organization, the step lists it, and he can simply continue. When he needs to add one, for instance for the authority's planning staff, he completes the **Add organization** form on that step. With an organization in place, he has a destination to pick for his routing rule.